A hobbyist named Lev stores the continuation string from a paused Claude API response in a spreadsheet cell, then reads it back to pick up where the response stopped. Somewhere along the way the last few characters get cut off, and his next call is rejected.

The rejection is `resumption_token_invalid`, which the Claude API beta Messages endpoint returns with HTTP status 400. It means that the value in `resumption.token` is malformed or was not issued by Anthropic. A shortened string fits the first case, and a made-up test value would fit the second. The error's `details` object, `BetaResumptionTokenInvalidErrorDetails`, repeats the same `error_code`.

Lev's fix is to send the token from the paused response, unchanged. He changes his storage so the string is kept whole and passes it back character for character.